**Retries ran out on 429s for one org. Does that wipe my pending "Look into" items?**

*My daily Security posture check holds mismatches until a second run confirms them.*

They stay pending. If calls to the Compliance API for an organization still fail after your retries, that organization is simply not read on this run. Such a run is neutral for a Look into verdict (a mismatch that may need a person): it doesn't count as the confirming run, and it doesn't restart the wait either. The next run that does read the organization decides.

Never record the failed call as a change to any control. To limit these gaps, pace your calls and handle 429 Too Many Requests responses.